A Linear API token that was mentioned during the design of a Claude Managed Agents agent has no effect yet. It starts to matter once it is bound and put to use, and the onboarding flow includes a smoke test to exercise it. Both the binding and the smoke test belong to session setup, the preparation of one run of the agent. The call in which the token binds is `sessions.create()`.